An engineer building an internal coding tool on the Agent SDK adds a key to `.claude/settings.json` and sees no change in behavior. She moves it to `~/.claude/settings.json` and gets the same result.

Her next step is to check whether the key's scope is `Host only`. In Claude Code, a key's scope says where it can be set, and `Host only` keys take effect through just three routes:

1. The `--settings` flag.
2. The Agent SDK's `settings` option.
3. The SDK's `applyFlagSettings()` method.

Since her tool runs through the Agent SDK, she can supply such a key in the `settings` option or through `applyFlagSettings()`. Someone launching Claude Code from the command line would use the `--settings` flag. Moving a `Host only` key between the user and project files does not make it take effect.